**Worked example: clearing a WhatsApp Business backlog with the LetsBot connector for Claude**

A shop owner runs WhatsApp Business through LetsBot and has added the LetsBot connector to Claude. A connector gives Claude named tools for another service, and each part of the owner's morning routine corresponds to one of those tool names.

1. **See what is waiting.** The owner asks which contacts are unread and which chats are theirs. The matching tools are `get_unread_contacts` and `get_my_chats`.
2. **Check a record.** One customer's details need a look, which is a job for `get_contact`; `get_contacts` is its plural counterpart. A correction goes through `update_contact`, and a new customer is added with `create_contact`.
3. **Respond.** A question about an order is answered with `reply_to_message`. A thank-you note needs only a reaction, so `send_reaction` fits. A message meant for someone else is passed on with `forward_message`.
4. **Organize.** The owner wants an important customer pinned (`pin_contact`), a finished contact archived (`archive_contact`) and an unwanted sender blocked (`block_contact`). A label is applied with `assign_label`, and `assign_moderator` assigns a moderator.

All four steps take place inside the owner's own LetsBot account. The connector's listing in the Claude marketplace says that everything is scoped to the user's account via OAuth, a standard for authorizing one application to access an account in another, so users only ever see their own data. The unread contacts in step 1 and the record in step 2 belong to this owner's account.